Removing a single Slack thread's transcript from Anthropic's side has no control in Slack or in the Claude admin settings. The route that exists for Claude Tag is deleting the session, transcript included, by its ID. This is available only to organizations on the Enterprise plan that have turned on the Compliance API, and it goes through that API's session delete endpoint, which is a beta feature.